Claude is labeled the "Leading model for AI agents" on Anthropic's AI agents solutions page. The claim under that label reads: "Claude is more advanced than other AI agents in AI agent scenarios from customer support to coding." This ranking is Anthropic's own statement about its product, and the sentence refers to Claude without naming a particular model version.